Every quarter, the developer of a marketplace messaging assistant sets a calendar reminder to email Anthropic and ask whether anything from her Claude Platform workspace has been kept outside her company's encryption key. She would prefer a record that she can check herself.

The Compliance API Activity Feed provides one. With customer-managed encryption keys (CMEK), Anthropic may preserve specific records under Anthropic-managed encryption in three narrow cases: retention required by law, exigent risk of serious harm, and violations of Section D.4 of the Commercial Terms of Service or equivalent terms in another applicable agreement with Anthropic. For every instance of preservation, a corresponding Activity Feed event is generated, and the event carries a reason code that conveys the purpose of the preservation.

She can replace the reminder with a review of the feed, looking for these events and reading each reason code.